**One view of the week ahead**

Every Monday, a regional sales rep for a coffee wholesaler spends her first stretch of the morning piecing together what matters most, which meetings are booked and what has changed since Friday. She would like all of that gathered in one place.

That is what attendees build in Anthropic's webinar "Building your first workflow with Cowork." The example project is a personal weekly digest made with Cowork, and it pulls together three things: the user's priorities, the user's calendar, and updates for the week. The digest is built live, hands-on and from scratch during the 45-minute session, with attendees following along. Anthropic says the session is most valuable for people who come with connectors ready to connect. The webinar also covers turning the finished digest into a scheduled task so that it runs automatically every week.